**How do I work out which region's key or bucket applies to a given Claude request on Google Cloud's Agent Platform?**

Look at the Google endpoint that the request is sent to. In Google-managed project data controls (a Claude API beta), keys and buckets are set per region, and the region codes map as follows:

- `us` covers the US multi-region endpoint and the regional endpoint of each location whose name begins with `us-`.
- `eu` covers the EU multi-region endpoint and the regional endpoint of each location whose name begins with `europe-`.
- `sg` covers the `asia-southeast1` regional endpoint.
- `global` covers the global endpoint, no matter where Google serves the request.

Treat the list as open, since Anthropic may add regions.